**I left `/v2.0` off the issuer URL and set the rule's audience to `api://` plus my app ID. Close enough for Claude API federation?**

Neither will pass, because Anthropic compares both values exactly during a Workload Identity Federation exchange. The `issuer_url` you register has to equal the Microsoft Entra token's `iss` claim, and a v2.0 token carries `https://login.microsoftonline.com/<TENANT_ID>/v2.0`, suffix included. The federation rule's `audience` has to equal the token's `aud` claim. For v2.0 tokens that is the client ID of the app registration representing the Claude API audience, the `<APP_ID>` GUID. The `api://<APP_ID>` form is the resource your workload requests from Azure. Decode a real token and copy `iss` and `aud` from it.